An independent financial consultant with a Claude Max subscription has no IT department and wants Claude available while he builds client presentations. He is unsure what name to look for or where to get it.

What he wants is Claude for PowerPoint, an add-in available on Pro, Max, Team, and Enterprise plans, and he can install it for himself in three steps:

1. Open the "Claude for Microsoft 365" listing on Microsoft AppSource: https://marketplace.microsoft.com/en-us/product/office/WA200010725?tab=Overview
2. Select "Get it now" to install.
3. Open PowerPoint, activate the add-in, and sign in with his Claude account.

The listing carries the Microsoft 365 name, so that is the title to look for. His PowerPoint must be a supported one: the web version, Windows build 16.0.13127.20296 or later with a Microsoft 365 subscription, or Mac version 16.46 or later on macOS 13.3 or later.